The reason a karaoke playlist recommender once kept its Claude traffic in the US no longer applies, and the team would now like better performance and availability. Their responses still report `"us"` in `usage.inference_geo`.

That is expected. When Claude Platform replaced the legacy US-only opt-out, it migrated such workspaces to `allowed_inference_geos: ["us"]` and `default_inference_geo: "us"`. Global routing, where inference may run in any available geography, takes two changes once data residency requirements permit it: include `"global"` in the allowed geos, and set `default_inference_geo` to `"global"`.

Both can be changed on the Data residency page of the Claude Console, `platform.claude.com/data-controls/residency`. With the Admin API, both fields go inside the `data_residency` object of an Update Workspace request:

```json
{
  "data_residency": {
    "allowed_inference_geos": ["us", "global"],
    "default_inference_geo": "global"
  }
}
```